Lena is building an internal dashboard with a card for the cloud bucket that receives her company's Claude inference data. Before designing the card, she wants to know what a lookup gives back.

The Claude API's beta Get External Storage endpoint, `GET /v1/organizations/external_storage/{external_storage_id}`, answers a successful request with status 200 and a `BetaExternalStorage` object, which describes a bucket in the organization's own cloud account. The documented example has nine fields:

```json
{
  "id": "estrg_01SDCCSbTxrXDpWc1phhtcfK",
  "created_at": "2024-10-30T23:58:27.427722Z",
  "display_name": "display_name",
  "provider_config": {
    "account_id": "111122223333",
    "bucket_name": "acme-safety-retention",
    "region": "us-east-1",
    "type": "aws"
  },
  "setup_template_version": "2",
  "status": {
    "type": "pending_configuration"
  },
  "type": "external_storage",
  "updated_at": "2024-10-30T23:58:27.427722Z",
  "user_profile_id": "uprof_01SDCCSbTxrXDpWc1phhtcfK"
}
```

They are `id`, `created_at`, `display_name`, `provider_config`, `setup_template_version`, `status`, `type`, `updated_at` and `user_profile_id`. The top-level `type` is `"external_storage"`, while `provider_config` and `status` are nested objects that each have a `type` of their own.